**Sourcing plan: filling five columns of a Claude Code activity report**

An analyst at a Claude Enterprise organization wants one row per Claude Code session. Two pipelines describe sessions. The Compliance API session endpoints are Anthropic-hosted, are pulled over HTTPS, and work with the existing Compliance Access Key. OpenTelemetry logging, available for Cowork and Claude Code, pushes data to an OTLP collector that you run along with its storage, after an admin sets an OTLP endpoint and content-capture settings.

| Column | Compliance API transcript | OpenTelemetry logging |
| --- | --- | --- |
| Prompts and responses | Included | Included, subject to content-capture settings |
| Tool inputs | Up to 10,000 bytes each by default | Truncated summaries |
| Tool results | Up to 10,000 bytes per text entry by default | Metadata such as size and success |
| Terminal type, workspace path | Not returned | Included |
| Token usage and cost | Not returned | Included |

For the first three columns, the Compliance API is the richer choice. Its 10,000-byte cut is only a default, for local and remote sessions alike, and up to about 1 MiB is available on request. File contents arrive through transcript tool calls as text only. Non-text content shows as a placeholder in local sessions and is omitted in remote ones. OpenTelemetry logging records files as paths, although Claude Code offers optional, size-capped settings that also capture tool result content and file contents.

Among these options, the fourth column can only come from OpenTelemetry logging, since neither session family returns host and device metadata.

The last column has two possible origins. If a collector is already running, OpenTelemetry logging supplies tokens and cost. If not, the Claude Enterprise Analytics API provides them. Dropping the terminal and workspace column would therefore let the analyst build the report without operating a collector.